A product built on the Claude API may want a customer's usage charged to the customer's Claude Platform organization, without asking that customer to paste an API key. Since November 17, 2026, Anthropic has offered a beta feature for this. It works if the customer's admin approves and if the customer's organization and the product's organization each pay Anthropic directly. Anthropic calls the feature linked billing.